A chatbot that resends its whole history would repeat a declined question on every follow-up unless it removes that question. The Model Context Protocol client in the Python "Build an MCP client" tutorial, which calls `claude-haiku-5-5` and needs MCP Python SDK 2.4.0 or higher, notes the history size before adding a query and rolls back to it:

```python
history_length = len(self.messages)
self.messages.append({"role": "user", "content": query})
# later, if the model declined:
del self.messages[history_length:]
```

The user sees "[The model declined to answer; the query is not kept in history]". The trigger is a Messages API response whose `stop_reason` is `refusal`.